Lena reorganized her Claude Code plugin into a base folder plus two optional add-on folders, each with its own slash commands buried a few levels down. Now she needs to tell Claude Code where all those commands are.

Her layout is the "Plugin Within Plugin" pattern from the plugin-structure skill in the plugin-dev plugin (anthropics/claude-plugins-official), which has a `core/` directory and optional extensions under `extensions/`. The plugin's manifest, `.claude-plugin/plugin.json`, lists each nested command directory in its `"commands"` array: one path for the core and one for every extension.

```json
{
  "commands": [
    "./core/commands",
    "./extensions/extension-a/commands",
    "./extensions/extension-b/commands"
  ]
}
```

Explicit paths matter because Claude Code doesn't support nested command discovery automatically. If Lena adds a third extension, its commands directory needs its own entry in the array.